Pointing a working US-only request at a model released before the Claude 4.6 generation turns it into a 400 error on the Claude Messages API. The cause is the geographic parameter in the body, which only Claude 4.6 and later models support. A request to an earlier model has to omit that parameter, or else move to a supported model such as `claude-opus-4-6`. The parameter in question is `inference_geo`.